**How to update a custom Agent Skill with the Claude API (Python SDK)**

An Agent Skill is a folder of instructions, scripts and resources with a `SKILL.md` file at the top. When you edit a custom Skill that you already uploaded, you publish the change by creating a new version of it.

1. Gather the whole folder. Each version is a complete snapshot, not a delta. A file left out of the upload is absent from the new version, even if the previous version contained it.
2. Check the `name` field in the YAML frontmatter of `SKILL.md`. It has to equal the name the Skill already has.
3. Call `client.skills.versions.create` with the Skill's ID. The helper `files_from_dir`, imported from `anthropic.lib`, collects the directory for upload.
4. Reference the result in a Messages request. Skills go in the `container` parameter, and the request includes the code execution tool, which Skills require.

```python
import anthropic
from anthropic.lib import files_from_dir

client = anthropic.Anthropic()

new_version = client.skills.versions.create(
    skill_id="skill_01AbCdEfGhIjKlMnOpQrStUv",
    files=files_from_dir("financial_skill"),
)

response = client.messages.create(
    model="claude-opus-5-6",
    max_tokens=4096,
    container={
        "skills": [
            {
                "type": "custom",
                "skill_id": "skill_01AbCdEfGhIjKlMnOpQrStUv",
                "version": new_version.id,
            }
        ]
    },
    messages=[{"role": "user", "content": "Use updated Skill"}],
    tools=[{"type": "code_execution_20250825", "name": "code_execution"}],
)
```

You do not choose the version identifier. The API generates one, in a form like `skver_01AbCdEfGhIjKlMnOpQrStUv`, and the SDK exposes it as `new_version.id`. Passing that value selects exactly the snapshot you just uploaded. To have requests follow whichever version is most recent, set `"version": "latest"` in the same place.